**If our Claude Tag sandbox already reaches a host, is adding an allow entry for it harmless? I'd like it on record.**

It can do damage. In a Claude Tag Bundle, an allow domain entry permits only `GET`, `HEAD`, and `OPTIONS` requests on port 443 unless you specify otherwise. For a host that the environment (Claude's sandbox) already allows, the entry can remove access, for instance by refusing `POST` requests or breaking client certificates. List each method or port that must keep working in the match fields. With the Python SDK (beta API, Claude Enterprise organizations only):

```python
client = anthropic.Anthropic()

domain = client.beta.organization.claude_tag.bundles.domains.create(
    "capp_011CZkZjLP1cWxj5EtMmdgbq",
    match={
        "hosts": ["status.example.com"],
        "methods": ["GET", "HEAD", "OPTIONS", "POST"],
    },
    action={"type": "allow"},
)
```